Enterprise Managed Auth for Claude connectors works with lazy authentication. It doesn't apply to authless MCP servers. The feature, available on Claude Team and Enterprise plans, exchanges a signed identity assertion for an access token at the connector's authorization server, so that an organization's users connect without an OAuth consent screen.